# Worked Example: Getting the Words of a Recorded Interview with Video to Text

A writer has a video of an interview between two people and wants to read the conversation as text. Pagespool's Video to Text, a plugin in the Claude marketplace, is described as doing this job. The steps below follow what its listing says.

**Step 1: Supply the recording.** The listing gives two ways: "Attach the video or link to the file." The writer can use whichever fits where the video is kept.

**Step 2: Ask for the transcript.** The plugin transcribes the video into a clean, readable transcript with times and speakers. For an interview, the speakers and times are the details that matter when matching a remark to a person and a moment.

**Step 3: Choose where the text arrives.** Delivery is either in the chat or as a file.

**Step 4: Request subtitles if they are wanted.** Subtitles come only on request. The listing's wording is "Subtitles too, if you ask for them." A writer who plans to show the interview with text on screen has to say so. The format named for subtitles is SRT.

**A variation.** Suppose the interview exists only as an audio file. The plugin includes a component named video-to-text, which is meant for cases when somebody wants the words of a recording as text, and its description covers an attached or linked video or audio file. The audio recording falls within that description, with the same two kinds of output: a transcript with times and speakers, or SRT subtitles.